**Sleep versus shutdown for Claude Code background sessions**

Putting your computer to sleep and shutting it down have different effects on Claude Code sessions running in the background. Sleep leaves them preserved, while a shutdown stops them. The reason is where they execute: on your machine, with no remote host keeping them alive. This local execution is a limitation of agent view, the research preview feature that shows all your background sessions on one screen.